**The bracketed buttons in my Claude Code mod all look the same. Is there a way to give one a keyboard shortcut, or make a less important one fade back?**

Both are props on the `Button` element, which by default draws its label in brackets. Combine `plain: true` with a `hotkey` for a plain button, or set `dimColor: true` for a dim one:

```javascript
const noop = () => {}

Box({
  flexDirection: 'column',
  children: [
    Button({ key: 'next', label: 'Next', hotkey: 'n', plain: true, onPress: noop }),
    Button({ key: 'skip', label: 'Skip', dimColor: true, onPress: noop }),
  ],
})
```

In a terminal pane, the first button reads `n: Next`, without brackets and with the `n` in color. The second keeps its brackets and shows Skip in gray. Here `noop` stands in for the callback each button runs.